A recipe-planning startup added one field to its session creation so that the agent could chat while fetching grocery prices. For one agent, the Claude Managed Agents create request now fails with a 400, and users see an error screen.

The field was `async_tools={"type": "enabled"}`, and the detail to inspect is `error.details.error_code`. If it is `"async_tools_unsupported"`, either a model doesn't support async tools, or they aren't offered to the caller or for the session's configuration.

The fix is to create the session again without the field, as in this Python SDK call:

```python
session = client.beta.sessions.create(
    agent=AGENT_ID,
    environment_id=ENVIRONMENT_ID,
)
```

Omitting the field means `{"type": "disabled"}`. In this fallback session the agent does nothing else until its tool calls have results, so tell the user that async tools are off.